**Tallying poll results in a Zoom App**

Reporting a count and a percentage for each poll option is simple when votes sit in an object keyed by participant, with the chosen option's index as the value:

```javascript
function getResults() {
  const counts = currentPoll.options.map((_, i) => 
    Object.values(currentPoll.votes).filter(v => v === i).length
  );
  return currentPoll.options.map((opt, i) => ({
    option: opt,
    count: counts[i],
    percentage: (counts[i] / Object.keys(currentPoll.votes).length * 100).toFixed(1)
  }));
}
```

The keys of `currentPoll.votes` are `participantId` values obtained from `zoomSdk.getMeetingContext()`, and the poll state is broadcast once a poll is created or a vote is recorded. This design belongs to the poll sample in the Zoom plugin's In-Meeting Apps guide, published in Anthropic's `knowledge-work-plugins` repository.